**Q: When some participant's network degrades mid-meeting, what does the Zoom plugin's `QualityMonitor` example actually do about it?**

It logs an alert that names the user. The C++ class, from the Windows Meeting SDK service-quality guide in the Zoom plugin for Claude, overrides the real-time callback `onUserNetworkStatusChanged` and compares the reported quality `level` with `Conn_Quality_Bad`:

```cpp
void onUserNetworkStatusChanged(
    MeetingComponentType type,
    ConnectionQuality level,
    unsigned int userId,
    bool uplink
) override {
    if (level <= Conn_Quality_Bad) {
        std::cout << "[ALERT] Poor network quality for user " << userId << std::endl;
        // Could trigger UI notification here
    }
}
```

The `type` parameter identifies audio, video or share, and `uplink` is true for sending and false for receiving, though this alert prints only `userId`. No UI notification is implemented; the comment marks the spot where one could be triggered.